# Lab notes: tuning request settings on a long cached conversation

An engineer wants to try several settings against one long Claude API conversation that uses prompt caching. The cache is layered as `tools` → `system` → `messages`, and invalidating a layer also invalidates what follows it. These notes record what to expect before each trial.

**Trial 1: a different `output_config.effort`.** The messages cache can be invalidated, and on some models the tool and system caches can go with it. On models with preserved thinking, existing thinking blocks remain valid. A control run that sends the default effort value explicitly is the same as a run that leaves the field out.

**Trial 2: different thinking parameters.** Expect to lose the messages cache every time. Models that render the thinking configuration ahead of the tools and system prompt lose those two caches as well.

**Trial 3: flipping `disable_parallel_tool_use`.** The messages cache is invalidated.

**Trial 4: adding an image to a text-only conversation.** Going from no images to images, or back, invalidates the messages cache.

**Trial 5: rewording the system prompt or fixing an early user message.** This trial can fail outright. On models with preserved thinking, an edit to the system prompt or to an earlier message invalidates every thinking block after the edit, exactly as a tool edit does. A request that returns those blocks can receive a 400 error. The safe version of the trial leaves history untouched and delivers the new instruction in an appended message.